**Q: Can I force a compaction on the Claude API, or am I stuck waiting for the token threshold?**

You can ask for it directly. Compaction, which compresses older conversation turns into a summary, comes in two forms. In the trigger-based form, you add `{"type": "compact_20260112"}` to `context_management.edits`, and the API summarizes once the history crosses a token threshold (150K input tokens by default, 50K at the lowest). In the on-demand form, which is in beta, you request the summary yourself and no trigger has to fire first.

The difference is who picks the moment. With a trigger, the token count decides. With on-demand compaction, your application decides when the conversation gets summarized.